**Why an edited plan survives later runs**

Edits to Claude's test generation plan are not lost when you rerun the parsing code in the Claude Cookbook's synthetic test data notebook. The same Python cell runs after every generation and always searches Claude's output for a `<planning>` block, yet it writes to the plan variable only if nothing is stored there. On the first run the variable is `None`, so the plan is captured; on later runs the assignment is skipped. The condition responsible is `if planning_match and not planning_text:`.

```python
planning_match = re.search(r"<planning>(.*?)</planning>", result, re.DOTALL)
if planning_match and not planning_text:
    planning_text = "<planning>\n" + planning_match.group(1).strip() + "\n</planning>"
```